A graduate student writing a literature review wanted to cite Anthropic's AI Fluency Index, but her advisor insisted on a methods paragraph first: how many conversations, from when, and how reliable?

For the February 2026 report, Anthropic ran its privacy-preserving analysis tool on 9,830 anonymized Claude.ai conversations, each including several back-and-forths with Claude. All came from a 7-day window in January 2026. The researchers recorded whether each of 11 directly observable fluency behaviors was present or absent, and a single conversation could show evidence of more than one. As a reliability check, they compared results across each day of the week and across the different languages in the sample, and found them consistent. Her paragraph should keep two limits visible: the data covers one week, and the sample consists of multi-turn conversations.